Getting a fresh environment key in self-hosted Claude Managed Agents on Kubernetes means deleting the old Secret and letting the server's next `helm upgrade` recreate it. Confirm the cause first. With `$server` set to your server Deployment's name in a second terminal, start `helm upgrade` again and, during its wait, print the Job's log:

```bash
kubectl -n cma-server logs job/$server-environment-<environment-name>
```

Find the environment name under `environments` in the server values file. When the log shows some other problem, solve it and leave the Secret alone. Run `kubectl -n <namespace> delete secret <name>` only when the log reads `Secret {namespace}/{name} records key {key}`.